# Before and after: tracing one plugin's installation settings through a launch

An organization-owned plugin in Claude Enterprise can hold one organization-wide installation setting plus one for each role-based access control group. This trace follows a plugin created through the Plugins API and two members: Priya, who is in the Pilot group, and Tomas, who is in no group holding a setting.

| Step | Organization-wide value | Pilot setting | Priya | Tomas |
| --- | --- | --- | --- | --- |
| Created; marketplace has no default | `not_available` | none | `not_available` | `not_available` |
| Pilot opens | `not_available` | `available` | `available` | `not_available` |
| Launch | `required` | `available` | `available` | `required` |
| Cleanup | `required` | removed | `required` | `required` |

**Creation.** A new plugin has no settings of its own. It takes its marketplace's default, or `not_available` (hidden) when nobody has set one. While the value comes from the marketplace default, the plugin reports `organization_installation_preference_inherited: true`.

**Launch.** Setting an organization-wide value ends inheritance. Tomas now has the plugin installed and cannot remove it. Priya, a pilot tester, can only install it on request, because a group's setting replaces the organization-wide value rather than adding to it.

**Cleanup.** The correct order is to set the organization-wide value, then remove the group's setting with `DELETE /v1/organizations/plugins/{plugin_id}/installation_settings/{target}`. Deleting the Pilot group would also clear the setting, but it would remove that group's settings from every plugin.

**Variations.** Had Priya also belonged to a group holding `auto_install` (installed, removable), she would have received it at the launch step, as the most permissive of her groups' values; the ranking is `required`, `auto_install`, `available`, `not_available`. Removing the organization-wide setting later returns the plugin to its marketplace default.